**Sent a request ten seconds ago and my new OpenTelemetry destination doesn't say Healthy in the Claude Console yet. Broken?**

Probably just early, since the status can take about a minute. The place to watch is the **Delivery** column on the Console's OpenTelemetry settings page. It should read **Healthy** after a Messages API request or a Managed Agents session runs in a workspace that the destination covers, so confirm that your request ran in a covered workspace. If the column reads **Failing** instead, hover over it and the Console shows the last error, which is your starting point for finding the cause.